A company has expanded into a new jurisdiction, and its IP counsel records this while working in the ip-legal plugin from Anthropic's claude-for-legal repository. He asks whether the update stays inside IP work or reaches the other legal plugins as well.

It reaches them. Company name, industry, jurisdictions, practice setting and stage are shared-profile items. The `/ip-legal:customize` skill tells Claude to write changes to those items to the shared file:

```
~/.claude/plugins/config/claude-for-legal/company-profile.md
```

That file sits one level above the ip-legal plugin's own config and is shared across all 12 claude-for-legal plugins. For that reason Claude is told to add a note: "This change affects all 12 plugins — any plugin that reads your jurisdiction footprint now sees [new value]." The counsel's new jurisdiction becomes visible to every plugin that reads the footprint.